Equal depth of investigation does not guarantee an equal number of reported bugs. When a review prompt asks for restraint, a model can examine code thoroughly and still write up fewer of the issues it looked into, especially the lower-severity ones. The eval then typically shows better precision and possibly worse recall. Claude Opus 4.8 can produce this pattern even though its underlying bug-finding ability has improved, with internal evals showing both higher recall and higher precision than prior models.